**Reads succeed, writes fail, and the network is wide open**

Chidi, a QA lead, asks Claude in Slack to submit test data to `example.com`. `GET` requests work, but every `POST` is blocked, although the environment's network access allows everything.

The cause is a domain entry. In Claude Tag, outbound requests from the sandbox cross Agent Proxy, the network boundary that applies admin rules. When an admin allows only some methods or paths on a domain, the environment's network access no longer applies to the requests Agent Proxy receives for that domain. With only `GET` allowed on `example.com`, `POST` is blocked there even if the environment allows everything.

Chidi should ask the admin to allow `POST` in that domain's entry, since the environment setting can't override it. A `*` entry behaves differently: limiting the methods or paths on it leaves the environment's network access in effect.